**Q: I'm a new CTO figuring out how to bring agents into my company. What did Ramp's CTO suggest when Boris Cherny asked him about this?**

Rahul Sengottuvelu, Chief Technology Officer at Ramp, got that question near the end of an "Office Hours with Boris Cherny" conversation titled "Building for the model that doesn't exist yet." Cherny asked what he would advise other CTOs who are adopting agents. Sengottuvelu began by granting that models have made a lot of progress and that "we have great tools at our disposal." His advice concerned something he thought people overlook: the rate of change, meaning how much things have been changing over the last few years. In his view, people pay too little attention to it.